# Troubleshooting signing in with Claude for a connector

These entries cover the beta option that lets people use their Claude account to sign up for your product while adding your MCP connector. It is configured through an OAuth app in the Claude Console.

**The connector is missing from the OAuth app's settings.** It appears only for someone who is an Admin of the Console organization and also manages the listing on claude.ai. Use a single Claude account that holds both roles; on a Team or Enterprise plan, that should be an Owner or Primary Owner.

**You aren't sure the listing qualifies.** Confirm that it is published and Verified (a decision Anthropic makes), that the connector is remote with one server address, that **Authentication requirement** is **Always required**, and that no form such as a region picker shows in Claude before connecting.

**A colleague can't sign in through a new app.** An app just created under **OAuth apps** starts in testing, and only its test users can sign in at that stage.

**One person has two accounts with you.** Check whether your product and your connector use separate OAuth apps. Each app issues a different user identifier (the `sub` claim) for the same person. Use one app for both.

**Users don't see the How do you want to sign in? dialog box after submission.** Open the app's **Settings** tab and read the connector's status under **Connectors**. The dialog box reaches users within about 2 hours after the status becomes **Live**. Even then it never appears in the Claude mobile apps, appears on Enterprise plans only on the connector's test page, and doesn't appear when a Team Owner adds the connector for the organization.